# Lesson: domain corrections when the MCP tunnel's server certificate is yours

A Claude Enterprise MCP tunnel install gets its server certificate in one of two ways: the operator supplies it, or the setup component issues it. This lesson covers the first case. Every install made with `kubectl apply` falls under it, and Docker Compose installs can as well. For research preview tunnels, the procedure requires release 3.0.0 or later.

Setup doesn't run when the certificate is your own, so the certificate is yours to verify. After editing the wrong domain or ID, check the certificate against the correct domain. Docker Compose adds a check on every host, run from the deployment directory:

```bash
sudo openssl x509 -in data/tls.crt -noout -ext subjectAltName
```

The command prints the names in that host's certificate. Compare them with the correct domain. A failed check, here or earlier, means renewing the server certificate for that domain.

Next come the added hosts, meaning the Docker Compose hosts added from the first one. A wrong value on such a host doesn't take it out of service. The host goes on accepting calls and failing them until its `.env` is corrected. When the correction introduces a new tunnel ID, the host also needs a connect token stored on it.

Applying the change differs by platform. A `kubectl apply` install applies it in the cluster. On Docker Compose, apply it on each host whose `.env` or token changed, and finish one host before starting the next.

None of the steps for setup-issued certificates, such as removing the stored domain, are part of this path. Once the own-certificate steps are complete, a tool call through the tunnel is the test.